A freight company runs an internal assistant in Claude Enterprise that reaches its shipment tools through an MCP tunnel. The tunnel stack is installed in two clusters. The platform engineer has moved the first cluster to a new connect token, the credential that the stack's tunnel client reads at startup, and wants the old one killed before lunch.

Revoking now would knock the second cluster offline, because an install of the tunnel stack disconnects when its token is revoked. The old token stays active until no install uses it. The engineer switches the second cluster, confirms that it runs on the new token, and only then asks an Owner or Primary Owner to revoke the old token in claude.ai.

This order is for routine replacement. A leaked token calls for the leaked-credential response instead, even on a research preview tunnel.